**Seeing what a Zoom Video SDK web app is doing**

To check event flow while debugging, the Zoom plugin's Video SDK web troubleshooting guide suggests printing each payload for four events: `peer-video-state-change`, `user-removed`, `user-added` and `connection-change`. Each listener is registered on the SDK client with `client.on()`.

```javascript
['connection-change', 'user-added', 'user-removed', 'peer-video-state-change'].forEach(event => {
  client.on(event, (payload) => {
    console.log(`Event: ${event}`, payload);
  });
});
```

For the SDK's own logging, the guide sets the level to `'debug'` through a separate call, `client.getLoggerClient({ level: 'debug' })`.